To keep the history tidy, Arjun's help-desk agent strips the model's reasoning out of each reply and keeps only the tool request before sending the conversation back. A colleague flagged this in code review.

The colleague is right. With extended thinking and tools on Claude Sonnet 5.5 (`claude-sonnet-5-5`) in the Claude API, thinking blocks carry a signature and are bound to the conversation so far. Earlier assistant content, including `thinking` and `redacted_thinking` blocks, must be passed back unchanged on each follow-up request.

In the Anthropic Python SDK, the fix is to append the whole assistant turn:

```python
full_conversation.append({"role": "assistant", "content": response.content})
```

That line keeps the thinking, text and `tool_use` blocks in their original order, exactly as received. Arjun can still truncate the reasoning when he prints it to a log, but the copy in `full_conversation` stays unedited.